**`schema:` and `format:`, the named arguments behind a PHP raw schema**

`schema:` belongs to `JSONOutputFormat::with()` and receives the JSON schema as an associative array. `format:` belongs to `OutputConfig::with()` and receives the object that the first call returns. Nested this way, they carry a structured outputs schema, the schema that Claude's response must follow, in the Claude PHP SDK. Both classes are imported from `Anthropic\Messages`.

```php
use Anthropic\Messages\OutputConfig;
use Anthropic\Messages\JSONOutputFormat;

$config = OutputConfig::with(format: JSONOutputFormat::with(schema: [
    'type' => 'object',
    'properties' => ['email' => ['type' => 'string']],
    'required' => ['email'],
    'additionalProperties' => false,
]));
```